**Listing Zoom recordings for a date range**

Fetching recordings between January 1 and January 31, 2025 from the Zoom REST API takes plain calendar dates, not full timestamps:

```bash
GET /v2/users/me/recordings?from=2025-01-01&to=2025-01-31
```

Here `from` and `to` each hold a date without hours, minutes or seconds. The recordings list is one of several Zoom endpoints that work this way. The partner-built Zoom plugin's API Architecture guide calls these date-only parameters and gives their format as `YYYY-MM-DD`.